**Troubleshooting interleaved thinking: Claude makes the next tool call without reflecting**

*Symptom.* An agent on the Claude Messages API, running Claude Opus 5.6 (`claude-opus-5-6`) with adaptive thinking, receives a tool result and issues another call straight away. You expected reasoning between the two calls and see none.

*Is the feature switched off?* Interleaved thinking is the reasoning that Claude does between tool calls, after a result comes back. It belongs to adaptive thinking, the mode in which Claude determines for itself when more thought is needed. The Messages API has it on by default, and Managed Agents, which sets adaptive thinking itself, has it on at all times.

*Likely cause.* On models with adaptive thinking, Claude Opus 5.6 among them, Claude often skips thinking when the next call is obvious. A missing thinking block can therefore be ordinary behavior. To read the reasoning that does occur in the Messages API, send `thinking={"type": "adaptive", "display": "summarized"}` (Python SDK syntax) and check the thinking blocks in every response of the loop.

*Fixes.* Two remedies apply when Claude moves on too fast:

1. Raise the effort setting.
2. Add an instruction to the system prompt, for example:

```text
After each tool result, reflect on what it shows and plan your next step before you act.
```

*Side effect to expect.* Additional reflection adds to the bill. Every round of thinking is charged as output when Claude produces it, and it is charged as input for the remainder of the turn. In a loop with many tool calls, reasoning from an early step keeps counting as input through the later steps.